When an app's spend for a customer hits 80 percent of its monthly spend cap, that customer hears about it from Anthropic. With a $200 USD cap, the notice comes at $160. The recipients are the customer organization's Admin and Billing members, who also receive a message when the connection is first made and when their organization unlinks the app. These notifications come with Linked billing, in beta on the Claude API.